An operations developer at a wholesale bakery plans to have Claude write weekly summaries of store orders. He spends most of his day in spreadsheets and wants a lighter way to practice writing prompts than a full course.

Anthropic offers the Google Sheets prompting tutorial for people who like to learn interactively. It is a lighter-weight version of Anthropic's prompt engineering tutorial, presented as an interactive spreadsheet:

```
https://docs.google.com/spreadsheets/d/19jzLgRruG9kjUQNKtCg1ZjdD6l6weA6qRXG5zLIAhC8
```

The other interactive option is the example-filled GitHub prompting tutorial in `anthropics/prompt-eng-interactive-tutorial`, which was written for Claude 3 models. Given his habits and his wish for something lighter, the spreadsheet is the natural pick. When he moves on to the real order summary prompt, the Claude docs page "Prompting best practices" is the living reference for techniques.